`mcpMessages(messages)` supplies the `messages` field of an `anthropic.beta.messages.create()` call when the conversation comes from a Model Context Protocol (MCP) prompt. The input to this beta helper of the Anthropic TypeScript SDK is the `messages` value destructured from `mcpClient.getPrompt()`, where `mcpClient` is a connected MCP client. It throws `UnsupportedMCPValueError` for a value that the Claude API doesn't support.

```typescript
import { mcpMessages } from "@anthropic-ai/sdk/helpers/beta/mcp";

const anthropic = new Anthropic();
const { messages } = await mcpClient.getPrompt({ name: "my-prompt" });
const response = await anthropic.beta.messages.create({
  model: "claude-opus-5-6",
  max_tokens: 1024,
  messages: mcpMessages(messages)
});
console.log(response.content);
```